Section 2.1 Study Rationale is part of `FDA-Clinical-Protocol-Template.md`, an asset of the clinical-trial-protocol skill in Anthropic's anthropics/healthcare repository. The file is an NIH/FDA template for Phase 2 and 3 trials run under an Investigational New Drug (IND) or Investigational Device Exemption (IDE) application. Its Study Rationale instructs the writer to state the problem or question and the reason for conducting the clinical trial. As examples of what the problem statement can describe, it lists the population, the disease, the current standard of care if one exists, and the limitations of knowledge or available therapy.